After a Claude Enterprise organization uploads a Plugin version, the response says what the version contains (`components`), its content scan (`content_scan`), who uploaded it (`created_by`) and how far it reaches (`reach`: `contained`, `privileged` or `remote`); each can be null. An excerpt:

```json
{
  "id": "pluginver_01KaZmQpRsTuVwXyZ2b4c6d8",
  "created_at": "2026-03-14T09:26:53.589793Z",
  "plugin_id": "plugin_01JyHfbRkZvD1gW7oTqXc3Ne",
  "reach": "contained",
  "type": "plugin_version"
}
```

`description`, `display_name`, `manifest_version` and `release_notes` are included as well. Together these fields form the `PluginVersion` object from the Claude Plugins API's Create Plugin Version call, which Claude Console and HIPAA-readiness organizations cannot use.